**After revoking: do installed copies recover?**

*We think our App Attest app has been compromised. If I revoke its access to Claude, can I flip it back on once we've investigated?*

No, revocation is irreversible. It revokes the integration's outstanding tokens, devices can no longer request new ones, and every bundle ID in the integration is affected. Access returns only when you create a new app integration and update the app to pass its client ID to `.appAttest(clientID:)` in Claude for Foundation Models (Swift, beta).

To revoke, open the Claude Console's App integrations page at `platform.claude.com/keys/app-integrations`. It lists integrations from every workspace in the organization, and the **Workspace** filter narrows the list. At the end of the integration's row, open **More actions** (three dots), select **Revoke** and confirm. A retired app is shut off the same way.